`client` is an optional argument of `ShoppingAgent` and `MerchantAgent`, the Messages API runtimes in anthropics/commerce-agents. When it is omitted, the agent constructs `AsyncAnthropic`, which reads `ANTHROPIC_API_KEY`, `ANTHROPIC_AUTH_TOKEN` and `ANTHROPIC_BASE_URL` from the environment. Exporting the last two of those variables points the repository's example APIs at a gateway. This agent passes no client and so uses the default:

```python
from pathlib import Path

from shopping_agent_runtime import ShoppingAgent

agent = ShoppingAgent(backend=your_backend, skills_dir=Path("shopping-agent/skills"))
```